A game studio likes that Claude follows pull request activity in its cloud sessions, but lead engineer Kofi wants to remove the tool that adds another repository. The studio uses a Claude Code self-hosted environment, a public beta for Team and Enterprise plans.

Both abilities come from Claude Code Remote, the MCP server attached to cloud sessions by Anthropic's control plane. To deny a single tool and keep the others, Kofi appends two more underscores and the tool name to the server's deny rule. The server can be registered under three names, matched exactly including case, so he writes the rule three times:

```json
{
  "permissions": {
    "deny": [
      "mcp__Claude_Code_Remote__add_repo",
      "mcp__claude-code-remote__add_repo",
      "mcp__bf7c680d-5fdc-5ef4-b4a0-abadb619bf0a__add_repo"
    ]
  }
}
```